**`stop_reason` on Claude Agent SDK results**

`stop_reason` tells you why the model stopped generating on its final turn. Its type is `string | null` in TypeScript and `str | None` in Python. Common values are `end_turn` (finished normally), `max_tokens` (hit the output token limit) and `refusal` (declined the request). On error results that the loop produced, it carries the value from the last assistant response before the loop ended. The result Claude Code synthesizes after a session crash carries `null`.

```python
from claude_agent_sdk import ResultMessage

def was_refused(message: ResultMessage):
    return message.stop_reason == "refusal"
```